Maggie Flinn, Lead Program Manager at HubSpot, used Claude Cowork to draft an enablement roadmap. She described the parameters, namely quarterly goals, monthly milestones and a focus on user engagement across HubSpot's AI tools, and added context about team structure, adoption data and governance needs. Cowork returned a six-pillar roadmap with phased goals across the full year, specific deliverables on timelines and a logical progression from foundation to scale to optimization. Flinn said that structural thinking is what saves her the most time.